Delivered OpenTelemetry data from Claude Platform is held outside Anthropic, by the service that you chose to receive it. From the point of delivery, that service's retention and access controls govern the spans. SDK spans, the ones that give you observability into your own client, take a direct route: they go from your environment to your exporter.